A user opens **Settings > Account** on claude.ai and unlinks an app under **External apps you signed in to with Claude**. From that moment the refresh token that the app stored for them no longer works. For an app using the Sign in with Claude beta, the visible result is a failed token refresh with the error `invalid_grant`. Relinking requires the user to sign in again and approve offline access, which lets the app keep its access.